**Q:** I'm new to async Rust and trying out the `anthropic` crate. How do I pull items out of a stream or a paginated list, and what happens if I stop partway through?

**A:** Streams in Anthropic's Rust SDK (the anthropic-sdk-rust repository) are read with `try_next().await?`. That covers the pagers as well, so `auto_pager()` and `pages()` are read in the same way as any other stream in the crate. According to the repository's CLAUDE.md, they are `Stream`s too, so `try_next().await?` is not the only interface they offer. As for stopping early, dropping a stream cancels it.